Dmitri operates a gateway that merges the functions of several backend servers into one list for an AI agent. Two of them, a wiki and a ticket tracker, each offer something called `search`, and one keeps overwriting the other. His quick fix is to prepend the name each server reports about itself.

In the Model Context Protocol (MCP), specification version 2026-07-28, tool names SHOULD be unique, but that uniqueness is scoped to one server. Clients or proxies that combine tools from many servers MAY therefore meet collisions like this, and SHOULD have a way to tell them apart, such as adding a server identifier as a prefix.

Dmitri's choice of prefix is the problem. The `name` in `serverInfo` is not guaranteed unique across servers and SHOULD NOT be used for disambiguation. He assigns his own identifiers instead, producing `wiki.search` and `tickets.search`.